An invoice-reconciliation sheet at a tabletop-game publisher has a "line item" column filled from the `description` string of the legacy cost report. The Usage and Cost Analytics API, in beta, returns no such string, so `group_by[]=description` has no direct equivalent.

Structured dimensions carry that information instead, and all seven fit in one request. With the Python SDK:

```python
import anthropic

client = anthropic.Anthropic()

rows = client.beta.organization.analytics.cost.list(
    starting_at="2026-09-01T00:00:00Z",
    ending_at="2026-10-01T00:00:00Z",
    group_by=[
        "model", "cost_type", "token_type", "context_window",
        "service_tier", "inference_geo", "speed",
    ],
)
```

The sheet can give each dimension its own column. Three other columns also change. `service_tier` holds the actual tier, where the legacy Usage and Cost API reported only `standard` or `batch`. `amount`, a decimal string in cents, has six decimal places, so `"123.45"` becomes `"123.450000"`. A new `list_amount` field gives the cost at list prices.